**Can a single request carry more than one schema-validated tool? My Python agent has several steps, each with different required arguments.**

Yes. List the tools together in one Claude API `client.messages.create` call and mark each definition `"strict": True`, which holds that tool's inputs to its own JSON Schema.

```python
client = anthropic.Anthropic()
response = client.messages.create(
    model="claude-opus-5-6",
    max_tokens=1024,
    messages=[{"role": "user", "content": "Help me plan a trip from New York to Paris for 2 people, departing June 1, 2026"}],
    tools=[
        {
            "name": "search_flights",
            "strict": True,
            "input_schema": {
                "type": "object",
                "properties": {
                    "origin": {"type": "string"},
                    "destination": {"type": "string"},
                    "departure_date": {"type": "string", "format": "date"},
                    "travelers": {"type": "integer", "enum": [1, 2, 3, 4, 5, 6]},
                },
                "required": ["origin", "destination", "departure_date"],
                "additionalProperties": False,
            },
        },
        {
            "name": "search_hotels",
            "strict": True,
            "input_schema": {
                "type": "object",
                "properties": {
                    "city": {"type": "string"},
                    "check_in": {"type": "string", "format": "date"},
                    "guests": {"type": "integer", "enum": [1, 2, 3, 4]},
                },
                "required": ["city", "check_in"],
                "additionalProperties": False,
            },
        },
    ],
)
```

Each tool has a separate `input_schema`, `required` list and `"additionalProperties": False`, so flights need three fields and hotels need two. The guarantee applies when the stop reason is `tool_use`.